An endpoint URL in Claude Console → Manage → Webhooks that still points to `/cma-webhook` reflects the old claude-cookbooks version of Anthropic's Slack example for Claude Managed Agents. People who configured that version have to edit the URL there, because the Anthropic webhook route is now this one:

```
/managed-agents/webhook
```

The new route is the one used by the claude-quickstarts version of the Slack × Claude Managed Agents app, found under `managed-agents/slack`.